The remote session messages endpoint of the Compliance API, `GET /v1/compliance/apps/sessions/remote/{session_id}/messages`, returns the transcript of one remote session: user prompts, assistant responses, and tool calls and results. It is available only to Claude Enterprise organizations. The example below authenticates with a Compliance Access Key in `x-api-key` and sets `anthropic-version: 2026-10-21`.

```bash
curl --fail-with-body -sS \
  "https://api.anthropic.com/v1/compliance/apps/sessions/remote/cse_01WpQrStUvXyZaBcDeFgHjK6/messages" \
  -H "x-api-key: $ANTHROPIC_COMPLIANCE_ACCESS_KEY" \
  -H "anthropic-version: 2026-10-21"
```